Managed Agents supports the MCP connector, Claude's feature for reaching remote Model Context Protocol (MCP) servers, on three platforms: the Claude API, Claude Platform on AWS, and Claude Models on Google Cloud (Anthropic managed). On each of them the support is in beta and covers all models. Microsoft Foundry is the exception. It lists the MCP connector for the Messages API only, also in beta and for all models, with no entry for Claude Managed Agents.